An agency developer, Lucia, already gets JSON plans back from her agent, but she casts the data by hand and reads it from whichever message arrives, including failed ones.

With structured outputs in the TypeScript Claude Agent SDK, validated data arrives in the result message's `structured_output` field. She should first confirm that the message is a successful, non-error result carrying that field, then run it through her Zod schema's `safeParse` and use `parsed.data` only when `parsed.success` is true.

```typescript
const FeaturePlan = z.object({ summary: z.string() });
const schema = z.toJSONSchema(FeaturePlan, { target: "draft-7" });

try {
  for await (const message of query({
    prompt: "Plan dark mode support",
    options: { outputFormat: { type: "json_schema", schema } }
  })) {
    if (message.type === "result" && message.subtype === "success" && !message.is_error && message.structured_output) {
      const parsed = FeaturePlan.safeParse(message.structured_output);
      if (parsed.success) {
        console.log(parsed.data.summary);
      }
    }
  }
} catch (error) {
  console.error(`Session ended with an error: ${error}`);
}
```

The `catch` handles the throw that follows an error result in a single-shot `query()`.